For two weeks, a marketing coordinator has been rewording her instructions to Claude for product descriptions, and she can't tell whether today's version beats Monday's. She started prompt engineering, the work of refining a prompt to get better output, without its groundwork. The evaluation answers in the Claude Cookbook guide "Retrieval augmented generation" (July 2, 2024) name three things to have in place first:

1. Clear success criteria.
2. Ways to empirically test against those criteria.
3. A first draft prompt to improve.

She already has the third item. For the first, she might decide that each description stays under 60 words and names the material. For the second, she could fix a set of 20 products, run every new prompt version on all of them, and count how many outputs meet both criteria. Each rewrite then produces a number she can compare.